**Stable stage of an MCP extension**

Stable is the lifecycle stage at which a Model Context Protocol (MCP) extension's behavior is fixed within a protocol revision. Protocol changes to a Stable extension are allowed only together with a new core protocol revision. Entry to Stable takes a second Extensions Track SEP (a numbered MCP proposal), the first one being the SEP by which an extension enters Beta. The other two stages are Experimental and Beta.